`anthropic-efs-verify` is the source identity for `anthropic-efs-${RoleDigest}-verify` (RoleDigest is the stack's 20-character value), the role behind "Test setup" and later checks on a customer-held Enterprise Frontier Safeguards (EFS) S3 bucket. Anthropic's CloudFormation template lets it put, get, delete and permanently delete objects, and list versions, solely under `verify/` and `safeguards-data/verify/`. It may also read the bucket configuration. In `inventory/` and `safeguards-data/inventory/`, the only files it can read are `manifest.json` and `manifest.checksum`, a grant (`ReadInventoryManifests`) that Anthropic was not using when the template was written.